# Code review: a smoke test for Sign in with Claude (Python)

A pull request adds a check to a web app that uses Sign in with Claude, a beta service configured as an OAuth app in the Claude Console. The function receives the parsed token response from a manual sign-in.

```python
def sign_in_worked(token_response: dict) -> bool:
    return bool(token_response)
```

**Comment 1: the check is too loose.** Any non-empty response passes. A successful test sign-in produces a token response that holds an `id_token`, so look for it:

```python
def sign_in_worked(token_response: dict) -> bool:
    return "id_token" in token_response
```

**Comment 2: one sign is visual.** The other mark of success is the app's name on Claude's approval page. This function never sees that page, so the test instructions should tell the tester to confirm it.

**Comment 3: who runs it.** The description says "any teammate can try it." The app is new and therefore in testing, where sign-in is limited to test users. Only the person who created the app is one by default. Working in the same company doesn't count: each teammate's Claude account email address has to be entered under **Test users** on the **Settings** tab, with a click on **Add** and then **Save changes**.

**Comment 4: reuse for the connector.** The code that sends users to Claude and signs them in can be added from an app or website, as here, or from a connector. Sign-up from a connector builds on the same steps as the app and website flow, so keep this helper where the planned connector work can call it.